List Agent Versions, a beta Managed Agents endpoint of the Claude API (`GET /v1/agents/{agent_id}/versions`), returns an object with two fields. `data` is an array of `BetaManagedAgentsAgent` objects, which are the versions of the requested agent. `next_page` is an optional string or null; it is the opaque cursor for the next page and is null when the results are exhausted.